How many people benefit from a skill is the question to ask when an owner rolls it out to a Claude organization on a Team or Enterprise plan. When most users will find it helpful, the skill should be on from the start. When it serves a specialized purpose, it should stay off for those who have no need of it. This on-or-off starting point is the skill's default status, and the recommendation is to match it to the breadth of the skill's usefulness.